An online tutoring vendor has an approved school district as a client and a bucket saved for the `us` region. Its Python developer wants to send the district's first message to Claude from the vendor's Google Cloud project.

This is a request under Enterprise Frontier Safeguards (EFS), the beta feature on Claude Models on Google Cloud (Google managed) that stores retained prompts and responses in the vendor's bucket. Install the Python SDK's Google Cloud support first. Then use the project ID, an endpoint in a region where a bucket was saved, and the district's user profile ID:

```python
from anthropic import AnthropicVertex

profile_id = "uprof_011CZkZCu8hGbp5mYRQgUmz9"

client = AnthropicVertex(project_id="my-project", region="us")

message = client.messages.create(
    model="claude-fable-5-2",
    max_tokens=256,
    messages=[{"role": "user", "content": "Hello"}],
    user_profile_id=profile_id,
)

print(message)
```

The example calls `claude-fable-5-2`. The `user_profile_id` parameter sets the `anthropic-user-profile-id` header, which identifies the end customer.